When approvers at go-live sign-off are looking at a bar they set themselves and at evidence they requested, their job is one of confirmation. Getting to that position depends on work done much earlier, when the team settles an agent's acceptance criteria with the right stakeholders. Anthropic's forward deployed engineers make this point in their playbook for moving an enterprise agent from idea to production, described in "How Anthropic's engineers turn ideas into AI agents" (December 7, 2026), and they identify go-live as the moment when that early agreement pays off.